# Forum answer: "Claude refused halfway through. Can another model pick up where it stopped?"

**Question.** I use the Anthropic Python SDK. A response from `claude-opus-5-5` ended in a refusal after some text had been produced. I would like a second model to continue that text instead of starting over.

**Answer.** Fallback credit on Claude Platform supports this. It is a beta feature, so both the original call and the retry go through `client.beta.messages.create` with `betas=["fallback-credit-2026-07-01"]`.

Start with `response.stop_details`. When it exists and its `type` is `"refusal"`, it may hold a `fallback_credit_token`, which you pass back in the retry's parameter of the same name. Next, look at `fallback_has_prefill_claim`. Only an explicit `false` rules out continuing. Some cloud platforms can omit the flag, so test with `is not False` and not with plain truthiness.

The continuation itself is an assistant message added after your original messages. Remove `tool_use` blocks from the refused content, and when the last block left is text, trim its trailing whitespace.

```python
def continuation(content):
    blocks = [block for block in content if block.type != "tool_use"]
    if blocks and blocks[-1].type == "text":
        blocks[-1] = blocks[-1].model_copy(update={"text": blocks[-1].text.rstrip()})
    return {"role": "assistant", "content": blocks}

details = response.stop_details
if details and details.type == "refusal":
    token = details.fallback_credit_token
    if token and details.fallback_has_prefill_claim is not False:
        response = client.beta.messages.create(
            model="claude-opus-4-8",
            max_tokens=1024,
            cache_control={"type": "ephemeral"},
            messages=[*messages, continuation(response.content)],
            fallback_credit_token=token,
            betas=["fallback-credit-2026-07-01"],
        )
```

If you wrap the call in a helper where the token is optional, write `fallback_credit_token=token or anthropic.omit` so the parameter is dropped when you have none. This snippet covers the first retry only; a 400 error here means you should try the original messages with the token next.